Priya maintains the small web service that receives incident alerts for her team's on-call agent. An MCP server will POST alerts to it, and she has started sketching her own header format and signature check.

She can drop the sketch. SEP-3415, the MCP Events Extension proposal (created 2026-10-05, status Final), adopts Standard Webhooks as a profile for webhook delivery, the mode in which a server POSTs signed events to a callback URL. The profile covers the `webhook-id`, `webhook-timestamp` and `webhook-signature` headers, `v1,` HMAC signatures, `whsec_` secrets and multi-signature rotation. Off-the-shelf verifier libraries exist in most languages, so Priya can use one of those. A defined asymmetric path, `v1a,`, comes with it.

The cost is a dependency on an external community specification. The proposal accepts that because the specification is small, stable and pinnable.